**Q: Before installing any SDK, could someone paste one complete, signed HTTP request to Claude in Amazon Bedrock? Region is `us-east-1`.**

This cURL command posts a message to the `bedrock-mantle` endpoint and signs it with AWS credentials from your environment:

```bash
curl https://bedrock-mantle.us-east-1.api.aws/anthropic/v1/messages \
  --aws-sigv4 "aws:amz:us-east-1:bedrock-mantle" \
  -u "$AWS_ACCESS_KEY_ID:$AWS_SECRET_ACCESS_KEY" \
  -H "x-amz-security-token: $AWS_SESSION_TOKEN" \
  -H "content-type: application/json" \
  -H "anthropic-version: 2026-10-21" \
  -d '{"model": "anthropic.claude-opus-5-5", "max_tokens": 1024, "messages": [{"role": "user", "content": "Hello, Claude"}]}'
```

The region appears twice, once in the hostname and once in the `--aws-sigv4` value. The `-u` option holds the access key and secret joined by a colon, and the session token travels in `x-amz-security-token`. Those three parts handle request signing, and you leave them out when you send a bearer token instead. Your AWS account needs model access enabled for the model.